**Does LibreOffice need manual configuration for `recalc.py`?**

*I figured I'd have to go into LibreOffice and set it up myself before the formula recalculation script in Anthropic's Excel demo agent would work. What settings does it want?*

You can skip that step. The `recalc.py` script, part of the xlsx skill in `excel-demo/agent` of anthropics/claude-agent-sdk-demos, configures LibreOffice automatically the first time it runs. LibreOffice itself is one of the demo's prerequisites, because the script uses it to recalculate formulas. To start that first run, activate the Python virtual environment from the agent folder and call the script:

```bash
source .venv/bin/activate
python .claude/skills/xlsx/recalc.py <excel_file> [timeout_seconds]
```